Savings of up to 87% per solved task on a coding benchmark, and up to 40% on typical workloads, came in Anthropic's tests without lower scores on SWE-bench Pro or Terminal-Bench 3. Exceptions existed, since two cases were more expensive in some tests and one research benchmark gave Claude Fable 5.2 a lower score. The lever is a model upgrade to a newer Claude version, which should be tested on your own tasks before switching.